**Q: Claude Code's file search isn't working on my machine, so I installed ripgrep myself. Nothing changed. Shouldn't it pick that up automatically?**

Installing the package is only the first half of the fix. Claude Code bundles its own `ripgrep` binary, and you also have to tell it to use the system copy. When the bundled binary doesn't run, the repair has two steps:

1. Install your platform's `ripgrep` package, which you have already done.
2. Set `USE_BUILTIN_RIPGREP` to `0`, either in your shell environment or in the `env` block of `settings.json`.

```json
{
  "env": {
    "USE_BUILTIN_RIPGREP": "0"
  }
}
```

With that variable at `0`, Claude Code uses your system `ripgrep` in place of the bundled one.